**What type annotation goes on the array that holds my chat history? Claude API, TypeScript SDK.**

Use `Anthropic.MessageParam[]`, the type that `@anthropic-ai/sdk` provides for the `messages` array. Each entry has a `role` and a `content`, and earlier replies from Claude go in as `assistant` entries:

```typescript
import Anthropic from "@anthropic-ai/sdk";

const client = new Anthropic();

const messages: Anthropic.MessageParam[] = [
  { role: "user", content: "My name is Alice." },
  { role: "assistant", content: "Hello Alice! Nice to meet you." },
  { role: "user", content: "What's my name?" },
];

const response = await client.messages.create({
  model: "claude-opus-5-6",
  max_tokens: 16000,
  messages,
});
```

The whole array is passed on each call because the Claude API is stateless, unless you use a message thread. The first entry must have the role `user`, as it does here.